# Troubleshooting MCP skill clients

These entries apply to clients of the MCP Skills Extension (SEP-2640, created 2026-04-23), which serves Agent Skills as `skill://` resources. The Python calls are the illustrative wrappers from the proposal's non-normative SDK guidelines.

## `list_skills()` returns nothing, or a known skill is missing

`await client.list_skills()` pages through `skills/list`, and an empty result is allowed. Servers with large, generated or otherwise unenumerable catalogs may return an empty or partial listing. If you have the skill's URI, neither of these calls depends on the listing:

```python
entry = await client.get_skill(
    "skill://acme/billing/refunds/SKILL.md")
content = await client.read_skill_uri(
    "skill://acme/billing/refunds/SKILL.md")
```

`get_skill` sends `skills/get` and returns the entry, listed or not. `read_skill_uri` wraps `resources/read` and returns content regardless of enumeration.

## A file no longer matches its digest

A digest mismatch is the typical reason to refresh an entry. Call `skills/get` for that one skill, and skip re-enumerating the whole catalog. Refreshing an entry and reaching an omitted skill are the two jobs `skills/get` exists for. A host is never obliged to call it to finish an entry that `skills/list` already returned.

## Directory listing is unavailable on a server

```python
entries = await client.read_directory(
    "skill://pdf-processing/templates")
```

This wrapper sends `resources/directory/read`, the optional method that lists a directory resource's direct children. Declaring the extension is not sufficient for it. The method is also gated behind the `directoryRead` capability setting, and a server that has not declared `directoryRead` never receives the call. Check for that setting before offering directory navigation against the server.